A board has told a regional bank's security manager to "improve detection," and he has no idea how to show progress on something so vague. Anthropic's Zero Trust for AI agents guide suggests replacing that goal with a map.

MITRE ATT&CK provides a standard vocabulary of attacker techniques, and most detection tools already use it. The guide recommends mapping detection coverage against ATT&CK, because knowing which techniques an organization can detect, and which it can't, is more useful than a general goal to "improve detection." Since most detection tools already use this vocabulary, the manager can sort techniques into those his team detects and those it misses, and bring the board a specific list of gaps in place of a general promise.